A financial year end is not filled in from a country's usual convention until the business owner has confirmed it. That condition applies when Claude cannot read locale from a tool, either because no ledger or storefront is linked or because the record lacks a field. Claude then puts one interview question to the owner, "Which country is the business in, and what currency do you invoice in?", as directed by `smb-onboard`, the onboarding skill of Anthropic's Small Business plugin.